The `/hiring-review` skill, part of the employment-legal plugin in Anthropic's claude-for-legal GitHub repository, reviews offer letters and any restrictive covenants in them. Its instructions tell Claude to end each review with a next-steps decision tree, a set of options for what to do next, as defined in the `## Outputs` section of the plugin's CLAUDE.md configuration file. The skill states the division of labor in one line: "The tree is the output; the lawyer picks."